# Server-to-Server Tokens and User Tokens in Zoom OAuth: A Comparison

The zoom-oauth skill, part of the partner-built Zoom plugin in the GitHub repository anthropics/knowledge-work-plugins, describes two ways of keeping a Zoom app supplied with valid tokens. Both kinds of access token last 1 hour, but they are renewed differently.

**Server-to-Server OAuth.** The skill also calls this Account Authorization and reserves it for backend automation in which no user interacts. The backend asks for a token directly:

```bash
POST https://zoom.us/oauth/token?grant_type=account_credentials&account_id={ACCOUNT_ID}

Headers:
Authorization: Basic {Base64(ClientID:ClientSecret)}
```

Zoom answers with `access_token`, `token_type` (bearer), `expires_in` set to 3600, `scope` and `api_url` (`https://api.zoom.us`). No refresh token comes back and no separate refresh flow exists, so when the hour is over the backend sends the same request again.

**User Authorization.** An app acting on behalf of a user holds a refresh token, a credential that it trades for a new access token:

```bash
POST https://zoom.us/oauth/token?grant_type=refresh_token&refresh_token={REFRESH_TOKEN}

Headers:
Authorization: Basic {Base64(ClientID:ClientSecret)}
```

The skill tells the app always to use the latest refresh token for the next request. If the refresh token expires, the app redirects the user to the authorization URL and the flow starts over.

| | Server-to-Server | User Authorization |
|---|---|---|
| Access token life | 1 hour | 1 hour |
| Refresh token | None | Yes |
| Renewal | Request a new token | `grant_type=refresh_token` |

The lifetime of the refresh token itself is not fixed. According to the skill it can vary, and roughly 90 days is common for some user-based flows. The advice is to treat that figure as behavior that can change, and to rely on runtime errors together with a fallback that re-authorizes the user.